`POST /v1/chat/completions`, the OpenAI-compatible endpoint of the Claude API, came under API tracing on December 15, 2026. Requests to it are covered by a span called `anthropic.chat.completions.create`. The content setting of the telemetry destination matters here: a destination set to Full content also receives the prompts and responses of these requests.